Claude Code 2.1.327 changed how Bash commands are treated when their variables expand to very long text. Such commands are denied. The denial comes with a message that offers two ways forward: use shorter values, or use a file. The condition concerns the expanded text of the variables, and the changelog describes it only as "very long", with no specific length given.